**Avoiding guesswork in grant and bid searches**

Searching for opportunities without knowing the applicant amounts to guessing, and each decision to pursue or drop one (the go/no-go) takes too long. That is the reasoning given in the reference file of the grant-rfp-writer skill, part of the Small Business plugin that Anthropic publishes in its anthropics/knowledge-work-plugins repository on GitHub. The skill's answer is a single record, assembled one time and consulted by all the steps that follow, called the organization profile.